**The minimum a Claude apps gateway configuration must contain**

A first configuration file for the Claude apps gateway doesn't have to mention spend limits, telemetry, managed policies or a model list. Those parts are optional and fall back to defaults when omitted. What `gateway.yaml` can't omit is five things: where to serve, who signs in, how tokens are minted, which PostgreSQL store to use, and where inference is sent. Their section names are `listen`, `oidc`, `session`, `store` and `upstreams`.